**Is ZDR just another program behind the Verification Portal link?**

*I figured any platform's customers could request zero data retention from the enrollment link and I'd track it the same way as the cyber program.*

Two corrections. First, that route is for platforms that Anthropic has told so: if Anthropic informed you that your end customers apply for zero data retention (ZDR) from the Verification Portal enrollment link, that is where they apply. Second, ZDR is handled separately from programs like the Cyber Verification Program, with conditions of its own and its own status field. Before you give ZDR to an end customer who applied, confirm that their data retention exemption is `active`.